Closing a connection before the JSON-RPC response has been delivered went from discouraged to conditionally allowed in the Model Context Protocol's Streamable HTTP transport. The earlier rule said a server SHOULD NOT close its server-sent events (SSE) stream until it had answered the JSON-RPC request it received. The revised rule says a server MAY close the connection early, provided an SSE event carrying an event ID has already been sent to the client. SEP-1699, created on 2025-10-22, specified this change; check the current MCP specification for later revisions.